An intellectual property counsel at an apparel brand has two letters on her desk. One resembles a kind of dispute the company once had with the same sender, and the other comes from a stranger over an unfamiliar issue. She wants to know how much the history should count.

In the portfolio cross-check of the `/demand-received` skill, part of Anthropic's claude-for-legal litigation-legal plugin, the first letter is a type match: a similar matter type with this counterparty in the past. The skill tells Claude to note it as precedent or context. It is probably a distinct matter, but the earlier one should inform the response strategy.

The second letter finds no match in the matter log, `_log.yaml`. The skill calls that case novel and tells Claude to treat it as fresh.